An IT administrator at a travel company keeps an inventory of the outside services that each tool talks to. The marketing team wants to manage ad campaigns from Claude, and she needs the name and address of the connection to record in her list.

The Windsor.ai for Paid Media plugin, made by Windsor.ai and listed in the Claude marketplace, includes a connector named Windsor Paid Media. The connector is the part of the plugin that links to Windsor.ai's service, and the address it connects to is:

```
mcp.windsor.ai
```

Her inventory entry has three parts: the plugin, Windsor.ai for Paid Media; the connector, Windsor Paid Media; and the host, `mcp.windsor.ai`.